**Q: `caption-status` and `caption-enable` in the Zoom Video SDK for Web hand my callback the same kind of payload, don't they?**

They don't. Both are live-transcription status events, but their arguments have different shapes. The `caption-status` event fires when the transcription status changes and passes a payload object with `autoCaption` and `language`. The `caption-enable` handler receives a single value, named `isEnabled` in the Zoom plugin's event-handling guide, which says whether captions are enabled or disabled. You destructure the first and use the second directly:

```javascript
client.on('caption-status', (payload) => {
  const { autoCaption, language } = payload;
  console.log('Caption enabled:', autoCaption, 'Language:', language);
});

client.on('caption-enable', (isEnabled) => {
  console.log('Captions:', isEnabled ? 'enabled' : 'disabled');
});
```